**What does "no domain is permitted" mean in a tool result? I definitely permitted some domains.**

It means the allowlists that bind that agent don't overlap. In a Claude Managed Agents (beta) multiagent session, `allowed_domains` lists intersect. If the session's agent allows only `example.com` and a listed subagent allows only `example.org`, nothing is left in common. The web tool isn't removed from the subagent. It remains available, but each call fails with a `url_not_allowed` error whose text includes `no domain is permitted`, and the tool description gives the model the same information.

Prevent this by keeping each listed agent's `allowed_domains` inside the `allowed_domains` of the session's agent. With `example.com` on the session's agent, `docs.example.com` is a safe entry for the subagent, because a listed domain covers its subdomains.